Say three Claude organizations serve your customers and you want to offer zero data retention (ZDR) from all of them. Kept separate, they require three acceptances of the terms, one in each. Joined in the Verification Portal, they need a single acceptance, made in an organization on the Claude API. It reaches those set to **Customer use** and leaves out any that are HIPAA-ready. Decide carefully, since you can't reverse the join yourself. The mechanism is organization linking, at https://portal.anthropic.com/linked-accounts.